**One instance refreshes the token, one leads reconciliation**

Two jobs in a horizontally scaled Zoom integration are shared singletons: rotating the access token when it needs a refresh, and acting as leader of the scheduler that reconciles meeting state through REST polling. For work of this kind, the Zoom plugin's `distributed-meeting-fallback-architecture.md` reference, found under `partner-built/zoom-plugin` in `anthropics/knowledge-work-plugins`, tells builders to coordinate instances with a distributed lock.